The `type` string in a code execution tool definition selects which tool version a Claude Messages API request uses. Updating that string moves a request among the three current versions: `code_execution_20250825`, `code_execution_20260120` and `code_execution_20260521`. The response blocks follow the same documented format for all three. This Python SDK argument picks the middle version:

```python
tools=[{"type": "code_execution_20260120", "name": "code_execution"}]
```